A backend developer at a logistics firm pastes the same three pages of routing rules into every API request and wants Claude to reuse them without the copy-paste. A custom skill fits: a directory with a required `SKILL.md` file that packages an organization's own workflows. The Claude Cookbook custom Skills tutorial (published October 15, 2025) handles this in two steps with the Anthropic Python SDK. Upload comes first, through `client.skills.create(...)`. The ID it returns then goes into the `container` parameter of a `client.beta.messages.create(...)` call.

```python
from anthropic.lib import files_from_dir

skill = client.skills.create(
    display_name="Routing Rules",
    files=files_from_dir("path/to/skill")
)

response = client.beta.messages.create(
    container={
        "skills": [{
            "type": "custom",
            "skill_id": skill.id,
            "version": "latest"
        }]
    },
    # ... rest of message parameters
)
```

Note that the two calls live in different namespaces: management sits under `client.skills`, and the message request goes through the beta client.